**The append-only rule for conversation history**

Append-only conversation history means that a harness, the code that runs an agent loop, adds new entries at the end of `messages` and leaves earlier turns unchanged. Follow this rule with Claude Fable 5.1. It is the fix in two situations: requests fail with `bound to a different conversation`, or the harness edits earlier turns between requests. Deleting or rewriting an earlier entry counts as an edit, and it invalidates the thinking blocks that came after that entry.